A school district's IT helpdesk agent runs on a server whose shell creates files with tight permissions by default. The administrator downloads the new server release into a scratch folder that gets wiped periodically and is about to unpack it there.

Both habits cause trouble in a Docker Compose upgrade of self-hosted Claude Managed Agents. The new stack runs from the place where the archive is put and extracted, so that place must be a permanent directory.

The second issue is the umask, the shell setting that restricts permissions on newly created files. If it is stricter than `022`, the new stack doesn't start. The administrator should loosen it before extracting the archive:

```bash
umask 022
```

The order is: place the archive in its permanent directory, set the umask if needed, then extract.